`view` is the Claude API memory tool command that Claude 4 and later models use both to check the memory directory and to read a file. It arrives in a `tool_use` block whose `name` is `memory`, with `command` and `path` inside `input`. The directory check looks like this:

```json
{
  "type": "tool_use",
  "id": "toolu_01C4D5E6F7G8H9I0J1K2L3M4",
  "name": "memory",
  "input": {
    "command": "view",
    "path": "/memories"
  }
}
```

Replacing the path with `/memories/customer_service_guidelines.xml` asks for that file's contents.